**`timeout_error` in the Claude API**

`timeout_error` is the type paired with HTTP 504, and it means the request timed out while processing. The Claude API also returns this type with other status codes. For instance, it comes with a 500 when a request reaches the server's time limit before the response starts. For long-running Messages API requests, use the streaming Messages API.